If you want Claude's responses to follow communication patterns based on your own writing or preferences, or you want a different tone and format, one personalization feature covers both goals. The same feature also applies when a particular task or topic calls for a specialized capability. In all of these cases, the Claude feature to reach for is skills.